**Advice only: no tools, no shared reasoning**

When a Claude executor model asks a stronger model for a plan mid-generation, it gets back the text of the advice and none of the thinking behind it. The consulted model works without tools and without context management, and the system prompt governing it comes from Anthropic. These limits describe the advisor model in the advisor tool, a beta feature of the Claude API.